**Refresh tokens in MCP authorization: OAuth 2.1 and OIDC**

Authorization in the Model Context Protocol (MCP) is built on OAuth 2.1. Many of the Authorization Servers in real MCP deployments also implement OpenID Connect (OIDC), and one key difference between the two lies in the handling of refresh tokens, which give a client long-lived access so that the user does not have to re-authenticate frequently.

Pure OAuth 2.1 gives a client no standard way to say "I want a refresh token." The Authorization Server makes that decision, weighing its own policies and the client's capabilities, for example whether the client's metadata lists the `refresh_token` grant type. OIDC keeps that logic and adds an explicit request: the client asks for the `offline_access` scope. The scope originated in OIDC but is not confined to it. Any OAuth 2.1 Authorization Server can adopt `offline_access` as its mechanism for letting clients request refresh tokens.

The difference caused practical trouble. When the proposal SEP-2207 was written, major MCP clients, including Cursor, Claude and VS Code, were not explicitly asking for refresh tokens through `offline_access`. They did not know whether a given Authorization Server supported the scope, expected it or required it.

SEP-2207, titled "OIDC-Flavored Refresh Token Guidance" and created on 2026-02-04, addressed this by guiding MCP implementations on how refresh tokens are issued and requested, with particular attention to Authorization Servers that support `offline_access`. It is a Standards Track proposal with Final status. Its text is preserved as a historical record of the design as accepted and does not reflect later protocol changes, so the current MCP specification and its changelog hold the authoritative requirements.